The fast mode removal for Claude Opus 4.8 was dated November 30, 2026 in the Claude Platform release notes of October 30, 2026. The notes also described what would follow: once the removal took effect, a request sent to `claude-opus-4-8` with this setting would return an error.

```
speed: "fast"
```

Developers who wanted to continue with fast mode were told to migrate to Claude Opus 5.5.